Before a Linux bot can join Zoom meetings, it needs access to both the REST API and the Meeting SDK. REST access comes from an OAuth app or a Server-to-Server OAuth app with the `meeting:read` and `user:read` scopes, plus `meeting:write` optionally if triggering meetings. SDK access calls for version 5.15 or later of the Linux Meeting SDK and JWT credentials (SDK Key and Secret). These prerequisites come from the Zoom plugin's Meeting SDK Bot (Linux) guide.